`APIStatusError`, in the `anthropic` package of the Claude Python SDK, catches every error response from the Claude API. It also catches an error event that arrives in a stream. Some HTTP statuses, 402 for example, have no dedicated class. To handle one of those, catch `APIStatusError` and compare its `status_code` with the status you are interested in.